**Design note: network paths for the Claude for Microsoft 365 add-in in Claude for Government**

Claude for Microsoft 365, in early access in Claude for Government, shows Claude in a pane inside Excel, Word, and PowerPoint. This note covers four of the paths that start on a user's device.

**Office to the Claude for Government host.** The add-in's manifest, a small XML file, contains the agency's host and tells Office to load the add-in from there. Sign-in and chat traffic also go to that host. Office on every device must reach it over HTTPS on port 443.

**Pane to the telemetry collector.** This path exists when a **Telemetry endpoint** is set. Each device's pane then sends telemetry straight to that collector.

**Pane to connectors.** Each pane also connects directly to every connector that applies to Claude for Microsoft 365.

The collector and the connectors share two requirements. They must be reachable from users' networks, and they must accept cross-origin requests, meaning requests sent from a page served by a different host. The origin to accept is the Claude for Government host, since that host is the add-in's origin.

**Browser to sign-in.** The user's default web browser handles sign-in rather than the pane. It needs the same hosts as Claude Desktop sign-in: the Claude for Government host, the Claude for Government sign-in service (a separate host supplied by the Anthropic representative), and the agency's identity provider.

**Software prerequisites.** Office must be one of the builds supported for the add-in in Excel, Word, and PowerPoint. Users also need the Microsoft 365 Apps versions and Exchange Online mailboxes that Microsoft lists as requirements for Centralized Deployment.